**Lambda calls still succeed with blocks turned on**

*I set this on the self-hosted Agent Proxy, yet a session's Lambda call as the proxy's AWS identity went through. Bug?*

```
SELF_HOSTED_AGENT_PROXY_BLOCK_DANGEROUS_CLOUD_CALLS=secrets,credentials,compute,storage
```

That's expected. The variable takes a list of call types to block, and yours omits `read-only`. Without that type, some calls that manage VMs or deploy or run code stay unblocked, including Lambda calls and most ECS calls. On AWS, the `compute` type's examples are EC2 and EBS.

Adding `read-only`, or setting `all`, limits calls as the AWS identity to certain S3 reads, so it doesn't suit sessions that need other AWS services. The blocks are best effort either way, so treat the identity's AWS permissions as the real limit.